**Two files at the top of the folder trigger a review**

A small bookkeeping-software team keeps `package.json` and `bun.lock` at the top of their plugin folder out of habit. Kwame, who handles submissions to the Claude plugin directory, finds the plugin held for a reviewer with the finding **Dependencies install from a lockfile**, though every other check passed.

The directory holds a plugin whenever `package.json` sits in the root of the plugin folder beside any of these lockfiles:

- `package-lock.json`
- `npm-shrinkwrap.json`
- `bun.lock`
- `bun.lockb`

Claude Code installs the packages in that lockfile when a user installs the plugin, so a reviewer always checks this choice. Kwame can leave the files and go through the review, or he can avoid the install by shipping the code in the plugin as source or as a bundled file, not as `node_modules`. Bundled files are checked like any other, so a hold can still apply.